An engineer maintaining a Ruby museum audio-guide service wants to try a Claude API capability that is still in beta. Exhibit descriptions currently appear on visitors' phones as they are generated, and the engineer fears that opting in means rewriting the display code.

Very little has to change. In the Anthropic Ruby SDK, streaming with beta features goes through `client.beta.messages.stream`, with the beta names listed in a `betas:` array. It has the same helpers as `client.messages.stream`, so the loop over `stream.text` and the call to `stream.accumulated_message` carry over:

```ruby
stream = client.beta.messages.stream(
  model: :"claude-opus-5-6",
  max_tokens: 64000,
  messages: [{ role: "user", content: "Describe the bronze helmet in room 4" }],
  betas: betas  # array of the beta names in use
)

stream.text.each { |text| print(text) }
message = stream.accumulated_message
```

`stream.text` belongs before `stream.accumulated_message`, since a consumed stream yields no text.